Kofi is designing an agent that extends a running comparison of irrigation systems week after week. He wants to see what a good resumed run looks like, so he can judge his own logs against it.

The Claude Cookbook context engineering tutorial (March 20, 2026) recorded one, using the Claude API's memory tool (`memory_20250818`), which keeps an agent's notes in a persistent `/memories` directory. The follow-up session proceeded this way:

1. It ran `view` on `/memories` and found one file.
2. It ran `view` on `/memories/aging_model_organisms_comparison.md`, roughly 2,700 tokens.
3. It read only the four source documents not yet covered: the Drosophila, zebrafish, naked mole-rat and rhesus reviews.
4. It updated the existing notes file with `str_replace` rather than creating a new file.

The run finished in 6 turns. If Kofi's agent clutters its directory instead, he can add "Do not create new files unless necessary" to its instructions.